**Q: My understanding was that nothing in the Claude Code JSON on the Enterprise Admin Console can run a command on a developer's machine, or that they'd at least be prompted. Still right?**

That holds for most of the JSON, with two exceptions: `hooks` and `statusLine`. Both settings run commands on the developer's computer, and Claude Code doesn't ask the developer first.

Timing matters here. Any values already saved for these two settings apply as soon as a developer has Claude Code 2.1.336 or later, so an old entry can start running after an update without anyone editing it. Read through the JSON on the **Claude Code** page (**Organization settings > Products > Claude Code**), and also check the JSON in each group's policy.